A travel-booking platform runs long-lived trip-planning assistants on Claude Managed Agents. One morning an admin changes a safety setting on the workspace, and two symptoms appear: the app can't start new planning sessions, and travelers who reply in sessions opened the day before find that their messages aren't accepted.

The setting was Enterprise Frontier Safeguards (EFS). On Claude Platform, a workspace with EFS on refuses certain features, and new Claude Managed Agents sessions are among them. Sessions that were already running are affected too, because they no longer take new messages once EFS is on.

Both effects follow from turning EFS on, so a team offering EFS to its customers should take stock of agent workloads before enabling it on an existing workspace. In this case, the trip planner's sessions can't continue in the EFS workspace.